**Q: How does Anthropic's legal plugin characterize the UK's data protection regime since Brexit? Is it treated as the same thing as the EU rules?**

It gets a separate entry. The compliance-check skill in Anthropic's legal plugin lists UK GDPR, with the United Kingdom as its jurisdiction, among the regulations to monitor beyond the EU's GDPR (General Data Protection Regulation) and California's CCPA/CPRA. The skill describes UK GDPR as the post-Brexit UK version, overseen by the ICO, and "similar to EU GDPR with UK-specific adequacy." In the skill's account, then, the two regimes resemble each other, while the UK has its own oversight body and its own adequacy.

The skill does not offer legal advice, and it asks users to verify current requirements with authoritative sources.